Collecting an agent's output from a Claude Managed Agents session is a list-then-download job. Say the agent saved three files under `/mnt/session/outputs/`. You make one call to find the files tied to the session and then three more, one to fetch each file. The finding call is `GET /v1/files?scope_id=$SESSION_ID`, sent with the beta header `anthropic-beta: managed-agents-2026-04-01`. Each fetching call is `GET /v1/files/$FILE_ID/content`. All of them go to `https://api.anthropic.com` with `x-api-key` and `anthropic-version: 2026-10-21`.